**Prerequisites for the Agent Sandbox `v1beta1` move**

The move to `v1beta1` shifts self-hosted Claude Managed Agents sandboxes on Google Kubernetes Engine (GKE) off the Agent Sandbox add-on's `v1alpha1` API. It requires a server that already runs the latest release, that release's archive with its images pushed, either Helm 3 or Helm 4.1.1 or later, and cluster administrator rights. Any automated sync, such as Argo CD's, stays turned off until its source matches the changes you make.